Nadia produces broadcasts for a conference organizer. Her streaming app needs the token that joins a Zoom webinar for live streaming, and she first looks for it among the general webinar read permissions.

It is listed under different scope names, ones that begin with `webinar_token`. A scope is a named OAuth permission for an app. According to the Zoom plugin's classic OAuth scopes reference in Anthropic's knowledge-work-plugins repository, the two relevant scopes are `webinar_token:read:live_streaming` and `webinar_token:read:admin:live_streaming`. They share the description "View live streaming webinar token information", and each is associated with a single API, Get a webinar's join token for live streaming.

Other streaming calls belong to other scopes. Get live stream details appears under `webinar:read` and `webinar:read:admin`, while Update a live stream appears under `webinar:write` and `webinar:write:admin`.